When Claude Code's Agent tool starts a fork, the fork shares its parent's prompt prefix, so nested `AGENTS.md` files already given to the parent's loop need no second attachment. The parent's record of delivered files is therefore copied to the fork. Two cases differ. Resuming a fork leaves it with the set its own loop was given. Forks with an empty `tool_use_id`, made by `/fork`, `/subtask` or `/btw`'s fork key with no tool call, begin empty because their transcript may be older than the parent's. In the two modes that load `AGENTS.md`, the agents-md mod handles this in its `agent.spawn` hook on `fork: true`.